Before switching on a new tool host for its dispatch agent, a courier company's developer notices that the host's certificate was issued by the company's own certificate authority. He wants to know what to do first and where the file goes on each of the team's two installs.

A self-hosted Claude Managed Agents server needs the authority's certificate before the Model Context Protocol (MCP) host is allowed. He saves that certificate as `ca.pem`, gives it to the server, and only afterward allows the host and applies that change. The place for the file depends on the install. On Kubernetes, it goes in the ConfigMap named by `server.trustedCA.configMapName` in the server values file. On Docker Compose, it goes in the file named by `SSL_CERT_FILE` in `.env`.